**Q: I added `--load-duration 60` to my stepped MCP Inspector run to control how long it lasts, and it wouldn't start. What's the right flag? Also, does it reconnect between steps?**

Use `--load-step-duration`. In a stepped or ramped MCP Inspector load run (one with `--load-steps` or `--load-ramp`), every stage runs for `--load-step-duration` seconds, and the default is `10`. Because that flag sets the timing, both `--load-duration` and `--load-requests` are refused.

```bash
mcp-inspector --cli <server> --method tools/call --tool-name search \
  --tool-arg query=mcp --load --load-steps 10,25,50,100 --load-step-duration 30
```

Here each of the four stages lasts 30 seconds. The run does not reconnect between steps: connections are opened once and serve every stage.